**What happens to a turn while our workers are down?**

*We plan to take the workers for our self-hosted Claude Managed Agents environment offline briefly. If an agent calls `bash` in that window, does my client need to send back a result?*

Your client has nothing to send. A call to a tool that a worker runs, `bash` included, normally doesn't pause the session at all. If no worker takes the call for about 3 minutes, the session pauses with a `stop_reason.type` of `requires_action` until a worker returns the result.

Keep the event stream open, and don't exit your loop on that idle event. The turn resumes when a worker runs the call. For a longer outage, remember that the server can close a stream after 10 minutes with no events.